An investor reviewing a contract-drafting startup notices that its oldest customers almost never cancel, and she wants to understand the mechanism. Anthropic's "The Founder's Playbook: Building an AI-Native Startup" calls it workflow lock-in, the quality that makes a product harder to leave. According to the guide, the longer users run a product inside their daily operations, the more deeply it becomes embedded in how they actually work. They build automations on top of it, train people to use it, and connect it to their data sources and other tools. Their prompts, refined workflows and standardized outputs all take shape around what the product does and how it does it. At that point, the guide says, switching goes from a product decision to a full-scale operational project.